A developer at a contract manufacturer wants to know what passes between the step that writes up a bad part and the step that hunts for its cause, so she can tell where a handoff might break. In Anthropic's claude-plugins-official GitHub repository, the claude-for-manufacturing plugin defines that handoff in `shared/contracts/ncr.md`, at contract version 4. The file sets the shape of the nonconformance report (NCR), the formal record that something did not meet its requirement. The `ncr-writeup` skill emits the NCR and the `root-cause-capa` skill consumes it. Two chains of skills use it: chain 2 (inspection to CAPA) and chain 5 (supplier escape to alternate source). The plugin keeps contracts in files separate from either skill because, as its contracts README puts it, a contract owned by its producer drifts toward whatever the producer found convenient.